**Q: Biomni benchmark results?**

Anthropic's customer case study on Biomni, the Stanford-built biomedical research agent powered by Claude, makes two benchmark claims. First, Biomni with Claude achieved human-level performance on two LAB-bench benchmarks, DbQA and SeqQA. Second, it reached state-of-the-art performance on Humanity's Last Exam and on 8 biomedical tasks. The two labels apply to different tests: "human-level" is the claim for LAB-bench DbQA and SeqQA, and "state-of-the-art" is the claim for Humanity's Last Exam and the 8 tasks. These results describe the Biomni agent running on Claude, and the case study lists them without scores or a Claude model version.